All managed identities and service principals in a Microsoft Entra tenant gain Claude API access if a Workload Identity Federation rule is scoped too loosely. The reason is that tokens for the registered audience are available to each identity in that tenant, so checking only the audience and tenant ID (`audience` and `tid`) singles out nobody. Two mistakes produce this outcome: giving `subject_prefix` a wildcard or only part of a GUID, and leaving out an identity match on `oid` (or on the client ID claim, `azp` or `appid`).